**Briefing: how skill-creator judges whether a skill is getting better**

*Subject.* Skill-creator is a plugin and skill in Anthropic's claude-plugins-official GitHub repository. It helps Claude create new skills, improve existing ones and measure their performance.

*The main mechanism.* Human review drives the process. Claude runs test cases, the user reviews the results, and Claude revises the skill from that feedback. Skill-creator describes the revision step as "the heart of the loop" and lists four things for Claude to keep in mind during it:
1. Generalize from the feedback.
2. Keep the prompt lean.
3. Explain the why.
4. Look for repeated work across test cases.

*When the loop ends.* Skill-creator names three stopping points. The user may say they're happy. The feedback may come back all empty, which indicates that everything looks good. Claude may also find that it is not making meaningful progress. Until one of these occurs, the instruction is to keep going.

*The advanced option.* Some situations call for a more rigorous comparison between two versions of a skill. The blind comparison system covers them. Two outputs go to an independent agent that is not told which is which, and it judges quality. The next step is to analyze why the winning output won. Claude reads `agents/comparator.md` and `agents/analyzer.md` for the details.

*Limits of that option.* Blind comparison requires subagents, and it is optional. Skill-creator's own assessment is that most users won't need it and that the human review loop is usually sufficient.